A purchase handed to Claude Duet doesn't always end with Claude Duet completing the payment. Certain sites are able to stop it from paying, and in that case finishing the purchase may fall to you. This site blocking is one of the current limitations of using Shop Pay, Shopify's wallet, with the Claude Duet research preview, which is offered in the US on Pro and Max plans.